Whether your agent has tools that you implement decides which ready-made worker fits a self-hosted sandbox in Claude Managed Agents (beta). A function like `get_order_status` must be registered with whatever worker answers its calls. That requirement rules out the `ant` CLI worker, where custom tool implementations cannot be registered, and leaves the SDK worker. If you follow the sandbox-per-session pattern, the inside of the sandbox is where that worker should run.